# Worked Example: Mapping a New-Matter Request to Relativity Plugin Tools

An administrator who uses the Relativity plugin for Claude wants a new matter in RelativityOne, a new workspace, and a group attached to that workspace. The plugin's marketplace listing names its tools without prescribing an order, so the sequence below is one illustrative way to match each part of the request to a tool name.

**Part 1: the client.** The administrator checks existing clients with `relone_list_clients`. If the client is missing, `relone_create_client` is the matching tool, and `relone_edit_client` covers later changes.

**Part 2: the matter.** The same three verbs apply. `relone_list_matters` shows the existing matters, `relone_create_matter` adds the new one, and `relone_edit_matter` changes it afterward.

**Part 3: the workspace.** Templates are listed by `relone_list_workspace_templates`, and creation belongs to `relone_create_workspace`.

**Part 4: the creation job.** Alongside the create tool, the plugin includes two tools named for workspace creation jobs. One is `relone_get_workspace_create_job` and the other is `relone_wait_for_workspace_create_job`.

**Part 5: review.** Once the workspace exists, `relone_list_workspaces` and `relone_get_workspace` retrieve it, and `relone_edit_workspace` handles adjustments.

**Part 6: the group.** `relone_add_workspace_group` attaches a group to the workspace. The result can be checked with `relone_list_workspace_groups`, and a group attached by mistake comes off with `relone_remove_workspace_group`.

Written as bare tool names, the path for a brand-new client looks like this:

```
relone_create_client
relone_create_matter
relone_list_workspace_templates
relone_create_workspace
relone_wait_for_workspace_create_job
relone_add_workspace_group
relone_list_workspace_groups
```